An owner who checks the buy list only when a customer asks for something already has a stock problem, while one who spends twenty minutes on it every Tuesday rarely runs out. That contrast between emergency and rhythm is why Claude proposes a repeating restock review, scheduled weekly or biweekly according to lead times, provided Google Calendar is connected. The offer is made a single time and dropped if refused, as specified by the inventory-planner skill in Anthropic's Small Business plugin.